More outright failures during API overload, in exchange for avoiding long waits, was the tradeoff that Anthropic's Claude Code changelog attributed to a change made in v2.1.110. Because of that tradeoff, release 2.1.111 undid the change. What it reverted was the cap on non-streaming fallback retries in Claude Code.